Many developers miss some of the rules for prompt caching in the Claude API, Anthropic says. A developer who wants those rules applied can ask Claude to "Improve my cache hit rate," provided the tool in use has the right skill available. The one that handles this request is the claude-api skill, which Anthropic lists as present in tools such as Claude Code and Warp.